**Q: Our plugin gets used across several projects and teams, and everyone wants slightly different validation rules. Which kind of hook would you reach for?**

A configuration-driven hook fits that case. In the plugin-dev hook-development reference from Anthropic's claude-plugins-official repository, this is a Claude Code hook script that reads its settings from a JSON file, `.claude/my-plugin.local.json` in the example. The reference recommends the pattern for four purposes: user-configurable hook behavior, per-project settings, team-specific rules, and dynamic validation criteria. The example locates the file under `$CLAUDE_PROJECT_DIR`, so each project can carry its own values for keys such as `strictMode` and `maxFileSize` while the script stays unchanged.